If no pull request runs begin after installing a review workflow in a freshly created GitHub repository, pushing any workflow is the suggested first step. The reason is an observation that GitHub did not start pull request runs in a brand new repository until one workflow had run on a push. Both the observation and the advice come from the CI README of the pull request review crew in anthropics/claude-quickstarts.